A managing director is deciding whether to let her deal team use Claude for the main document in a company sale. Before agreeing, she wants to know the order in which the work happens, so she can tell where her people will need to supply material and what they will receive.

The cim-builder skill in the Investment Banking plugin (in Anthropic's anthropics/financial-services repository) lays out a four-step workflow for a Confidential Information Memorandum, or CIM. Step 1 is gathering source materials, in which Claude is told to ask for inputs such as management presentations and historical financials. Step 2 applies the standard CIM structure, an eight-part table of contents. Step 3 is drafting under the skill's guidelines on tone, narrative, data, visuals, length and confidentiality. Step 4 produces the output, a Word document and a separate Excel appendix. Her team supplies its files at the first step.